Before promising a delivery date, an engineering manager at an events company wants to know how large a job it is to wrap Zoom's video REST endpoints in an internal client library.

The Video SDK API reference in the Zoom plugin for Claude (`video-sdk-api.md`, in anthropics/knowledge-work-plugins) counts 38 endpoint operations spread over 28 path templates. There are fewer paths than operations because some paths accept several HTTP methods; `/videosdk/sessions`, for example, takes both GET and POST.

The operations fall under 4 tags, which are the groupings the reference uses:

| Tag | Operations |
|---|---|
| Byos Storage | 6 |
| Cloud Recording | 6 |
| Sessions | 21 |
| Video SDK Reports | 5 |

Sessions holds 21 of the 38 operations, more than half. Byos Storage, which covers Bring Your Own Storage, and Cloud Recording have six each, and Video SDK Reports has five.